# Worked Example: Reviewing a Host Flow Against the Zoom Plugin's macOS Pattern

Suppose a developer is building a macOS app on the Zoom Meeting SDK in which a user hosts meetings. The first draft asks the backend for a signature, starts the meeting, shows the host controls as soon as the meeting window opens, and contains no code for the moment the meeting is over. The start (host) pattern in the Zoom plugin for Claude, part of Anthropic's knowledge-work-plugins repository, points to three corrections.

**Correction 1: the backend response is incomplete.** In the plugin's host flow, the backend provides two items, the host's `ZAK` and a role-aware signature. The `ZAK` is the host token, and the start flow executes with it. The developer changes the backend to supply both items and changes the app to start the meeting with the host token.

**Correction 2: the controls appear too early.** The pattern states the condition as "Host-only controls enabled after privilege verification." The draft displayed them with no such check. In the revision, the host-only controls stay disabled until the privilege has been verified.

**Correction 3: the exit is unhandled.** One of the pattern's guardrails calls for explicit handling of leave and end transitions for cleanup. The developer adds handling for both cases, leaving the meeting and ending it, and performs cleanup in each.

After these changes the app receives the `ZAK` and role-aware signature, starts with the host token, verifies privilege, enables host-only controls, and cleans up on leave or end.